When nothing in a Claude Enterprise rollout objective requires a pilot or a wait, and just a few groups do work that needs a specialized tool, the admin can give everyone the general-purpose ways of using Claude and reserve the specialized ones for those few groups. For instance, all groups might get Claude chat and Claude Cowork while only groups that write code get Claude Code. This pattern of granting surfaces, the places members use Claude, is called "broad first, specialized where needed."